An operations engineer, Lena, is deciding what her team's MCP server should write to disk. She asks whether its record of which callback addresses have agreed to receive traffic needs to survive a restart.

In the MCP Events extension (SEP-3415, created 2026-10-05, status Final), that record is the webhook verification cache, and ordinarily it does not need saving. It is in-memory soft state scoped by a TTL, like the subscription itself. After a restart, the server verifies the endpoint again on the next `events/subscribe`.

There is one exception. If Lena's server persists no-expiry subscriptions across restarts, it MUST persist their verification status alongside them. Such a subscription resumes delivery without the client resubscribing, so no later handshake will occur to establish the endpoint's consent, and the stored record exists only because verification had succeeded.